Learners at a driving school ask a chat assistant what lessons cost. The price list address sits in the system prompt, yet the Claude API's web fetch tool won't open it. The tool fetches only URLs from permitted origins, and three kinds of content don't qualify alone: the system prompt, Claude's own output, and results from other server-side tools such as code execution, the MCP connector, or tool search. Asking Claude to repeat the link first wouldn't help, since that is still Claude's output. The fix is to put the address in a user message as well, as in this Python SDK call:

```python
client = anthropic.Anthropic()

response = client.messages.create(
    model="claude-opus-5-6",
    max_tokens=4096,
    messages=[
        {
            "role": "user",
            "content": "What does a lesson cost? Prices: https://example.com/prices",
        }
    ],
    tools=[{"type": "web_fetch_20250910", "name": "web_fetch"}],
)
```

URLs in client-side tool results and in earlier web search or web fetch results are also fetchable by default.